Involuntary removal is the provision of SEP-2148 (MCP Contributor Ladder, created 2026-01-15, status Final) that allows a contributor's role in the Model Context Protocol project to be revoked. It applies in two cases: code of conduct violations and sustained non-participation. Revocation follows appropriate review processes. It is distinct from stepping down, which a contributor may choose to do for any reason.